`/fewer-permission-prompts` is a Claude Code skill that reduces how often you are asked for permission. It scans your transcripts for common read-only Bash and MCP tool calls, then adds a prioritized allowlist to the project's `.claude/settings.json`. The scan targets read-only calls, and the file it changes is the project settings file.

```
/fewer-permission-prompts
```